A golfer who wants one-on-one instruction from a PGA of America Golf Professional, chosen to suit what they hope to achieve, how well they currently play, where they are and when they are free, can look for that coach through Claude. The app built for this purpose appears in the Claude marketplace plugins directory under the tagline "Find a golf coach," and its name is PGA – Play Golf.